**Using an MCP server from a self-hosted sandbox without a tunnel**

You may want an agent to use an MCP server in your network but prefer not to set up an MCP tunnel for Anthropic to reach it. With a self-hosted sandbox in Claude Managed Agents (beta), you already run a worker that executes tool calls locally and posts the results back. That worker can provide the server's functionality too, once you wrap the MCP server as custom tools.